**What the Background Remover plugin includes**

The Background Remover plugin in the Claude marketplace, which cuts subjects out of images from a user's MegaScenes library, has two components under its "What's included" heading. One is Megascenes Background Remover, which connects to megascenes.com. The other is a component named `background-remover`, written in lowercase with a hyphen.